`name:`, `model:`, `system_:` and `tools:` are the keywords given to `client.beta.agents.create`, the Ruby SDK's beta method for defining a Claude Managed Agents agent. `model:` is written as a Symbol, for example `:"claude-opus-5-6"`. `system_:` holds the system prompt and ends in an underscore so that it does not shadow `Kernel#system`. The resulting agent is reusable and versioned, and a session later points to it through `agent.id` and `agent.version`.

```ruby
agent = client.beta.agents.create(
  name: "Coding Assistant",
  model: :"claude-opus-5-6",
  system_: "You are a helpful coding assistant.",
  tools: [{
    type: "agent_toolset_20260401",
    default_config: {permission_policy: {type: "auto"}},
    configs: [
      {name: "web_fetch", enabled: false},
      {name: "web_search", enabled: false}
    ]
  }]
)
```